Prices went missing from an equipment-rental agent's instructions. The developer had written "$25 deposit" in a system prompt inside a bash heredoc opened with `<<YAML`, and the shell treated the dollar sign as something to expand before the text was sent.

When a heredoc supplies the request body to `ant`, the Anthropic CLI for the Claude API, quoting the delimiter as `<<'YAML'` disables shell expansion inside the body:

```sh
ant beta:agents create <<'YAML'
name: Rental Desk Agent
model: claude-opus-5-6
system: |
  Every rental needs a $25 deposit.
  State the deposit before confirming a booking.
tools:
  - type: agent_toolset_20260401
    default_config: {permission_policy: {type: auto}}
    configs:
      - {name: web_fetch, enabled: false}
      - {name: web_search, enabled: false}
YAML
```

Only the opening delimiter carries quotes, and a bare `YAML` line closes the body. `system: |` starts a multi-line prompt, and `tools:` holds a list. Both web tools are off because this agent doesn't need the web. Agents are a beta resource under `beta:`.